Knowing that an agent is risky is not enough for the developer of a restaurant supply ordering bot. His manager wants to hear what happened, what proves it, and what should change. His instinct is to dig through every recent conversation until something looks wrong.

The **Risk detection** page in self-hosted Claude Managed Agents leads him there in two selections. After a check ends, the page lists one row for each risk and agent. He selects a risk, and then selects a session under it.

That view holds three things, which match the manager's three questions: the finding, the evidence, and a recommended fix. The page is in the console on the team's own server, and results appear once **Check running** is no longer displayed. The guidance on investigating a flagged agent follows the same path.